`"active": true` marks the tab the executor left active, which need not be a newly opened one. With the Claude API's browser use tool (`browser_toolset_20260801`), a clicked link may open a tab Claude didn't request. The click's `tool_result`, with `"toolset_name": "browser"`, acknowledges the click and reports both tabs in a `browser_state` block. Here the original `tab-1` stays active:

```json
"content": [
  { "type": "text", "text": "Clicked element ref_5." },
  {
    "type": "browser_state",
    "tabs": [
      { "tab_id": "tab-1", "title": "Documentation", "url": "https://example.com/docs", "active": true },
      { "tab_id": "tab-2", "title": "Pricing", "url": "https://example.com/pricing" }
    ],
    "state_changes": [{ "type": "tab_opened", "tab_id": "tab-2" }]
  }
]
```